**Will the "different conversation" thinking error go away if I wait?**

*I found the code that rewrote an earlier message, shipped a fix, and queued the failed Claude API conversations to resend overnight. Good plan?*

They'll fail again. The same history produces the same 400 `invalid_request_error`, and repairing the code doesn't help a conversation whose history still holds the edit.

Each stuck conversation needs one of two treatments:

- Send the `thinking-binding-controls-2026-08-01` beta header and set `thinking.block_binding.prefix_mismatch_behavior` to `"drop_block"`, on the retry and all later requests in that conversation. Claude Sonnet 5.5 and Claude Haiku 5.5 accept `block_binding` only with `thinking: {"type": "adaptive"}`.
- Strip the block the error names, plus every `thinking` and `redacted_thinking` block that follows it, and leave them out from then on.